# Lab exercise: predict, then click

This exercise uses the console of a self-hosted Claude Managed Agents server, the webpage that the server provides at its API address. You need to be signed in. Write down each prediction before reading the answer.

**Part 1: create the agent.** Select **Agents** in the sidebar and click **Create agent**. Pick **Blank agent** as the starting point, type a name such as `lab-agent`, and click **Create agent**.

*Predict:* which page appears? *Answer:* the new agent's own page.

**Part 2: start the session.** On that page, click **Start session**, select an environment, and click **Create session**.

*Predict:* does the choice of environment matter? *Answer:* yes. The built-in tools of a blank agent, such as `bash`, are run by a worker, so pick an environment that a worker is polling. Administrators create environments, and they can confirm this on the environment's **Workers** tab.

**Part 3: send a message.** In the box at the bottom of the session's page, ask the agent to list files with `bash`, and send it.

*Predict:* must you reload to see progress? *Answer:* no, the page updates while the agent works.

**Part 4: two kinds of waiting.** Explain each situation.

- *The tool call's card shows **Approve** and **Deny**, and the session's badge says **Idle**.* The call is waiting for you, and one of those two buttons is the next step.
- *The first tool call sits there, and the environment has no worker.* The call is waiting for a worker and goes on waiting until one runs it. Ask an administrator to check the **Workers** tab.

**Review question.** Name the three stages in order. They are creating an agent, starting a session, and sending a message.